**Decision guide: considering the freee plugin for Claude**

Three questions help a freee user assess the freee plugin, which connects freee's products to Claude, against what its Claude marketplace listing states.

**1. Does the work resemble the listed examples?** The listing offers one use for each of five products:

- In freee Sales, computing client margins.
- In freee Project Management, logging work hours.
- In freee Invoicing, importing spreadsheet-based estimates.
- In freee HR, calculating complex payroll allowances.
- In freee Accounting, generating financial reports.

**2. Which tools does the plugin bring?** There are 13. The group with the `freee_api_` prefix has six members: `freee_api_delete`, `freee_api_get`, `freee_api_list_paths`, `freee_api_patch`, `freee_api_post` and `freee_api_put`. The remaining seven are `freee_auth_status`, `freee_clear_auth`, `freee_current_user`, `freee_get_current_company`, `freee_list_companies`, `freee_server_info` and `freee_set_current_company`.

**3. Is the developer trusted?** The listing warns users to rely only on plugins whose developers they trust. Which tools a developer makes available is outside Anthropic's control. Anthropic also cannot verify that those tools will behave as intended or stay the same.

A user whose tasks match the examples, who has read the tool names and who trusts the developer can use the listing's "Add to Claude" link, which opens in a new tab.